**Q: I'm new to MCP. If a tool needs to ask the user something halfway through, what actually goes back and forth?**

Under the Multi Round-Trip Requests (MRTR) pattern in the MCP 2026-07-28 specification, two separate requests are exchanged:

1. The client sends `tools/call` with id 1.
2. The server replies with an `InputRequiredResult` carrying, for example, an `ElicitRequest` (a question for the user) and `requestState` (an opaque string holding the server's context). This reply terminates the initial request.
3. The client prompts the user and collects the responses.
4. The client retries `tools/call` with id 2, including `inputResponses` (the answers) and the `requestState`.
5. The server reconstitutes its state, completes execution and returns the final `CallToolResult`.

The same sequence applies to the other two supported requests, `prompts/get` and `resources/read`.